Claude Haiku 3.5 (`claude-3-5-haiku-20241022`) no longer serves requests on the Claude API, because it is retired. The deprecation came on December 19, 2025, when Anthropic notified the developers using the model of the upcoming retirement. Retirement took place on February 19, 2026. Anthropic lists `claude-haiku-4-5-20251001` as the recommended replacement for this model.